# One alias, two configurations: with and without `behavesAs`

A gateway routing alias such as `acme-claude-sonnet` doesn't name a specific Claude model. Claude Desktop on third-party (3P) handles it differently depending on whether its `inferenceModels` entry has `behavesAs`, the field that names the Claude model behind the ID.

**Without the mapping**

```json
{ "inferenceModels": [{ "name": "acme-claude-sonnet", "maxEffort": "max" }] }
```

Users can't adjust effort. On providers other than Amazon Bedrock and Google Cloud's Agent Platform, and on all providers from version 20.24353.0, the `maxEffort` cap is never exceeded. If the alias is the default model, new conversations and sessions start at `defaultModelEffort`, up to the cap. When `maxEffort` is the only key set, as above, they start at the cap, except that version 20.24353.0 or later starts them at High when the cap is higher than High.

**With the mapping (Claude Desktop 4.29.0 or later)**

```json
{
  "inferenceModels": [
    { "name": "acme-claude-sonnet", "behavesAs": "claude-sonnet-5" }
  ]
}
```

The alias keeps its name in the picker and gains the controls of Claude Sonnet 5. Its effort levels appear in both the Claude tab and the Code tab, while its **Thinking** switch appears in the Claude tab. The starting level becomes the one recommended for Claude Sonnet 5, still subject to `defaultModelEffort` and `maxEffort`.

The mapping doesn't change the ID in requests: the provider receives `acme-claude-sonnet`, the value of `name`, and not `claude-sonnet-5`. Through an LLM gateway, sessions also assume Claude Sonnet 5's context window, so map an alias to a model with a larger window only if the alias accepts the larger requests. Requests past the real limit fail at the provider.